**Watching tool arguments stream in with the Ruby SDK**

*When Claude calls one of my tools during a stream, I'd love to show the arguments appearing live in my terminal. Does the input come all at once, or can I catch it along the way?*

It comes in pieces, so a live display works. With the Claude API Ruby SDK, tool input is delivered as fragments in `Anthropic::Streaming::InputJsonEvent` events, and each event exposes its fragment through `partial_json`. Given `stream`, a new stream created by `client.messages.stream` with `tools:`, filter for that class:

```ruby
stream.each { |event| print(event.partial_json) if event.is_a?(Anthropic::Streaming::InputJsonEvent) }
```

Each `partial_json` value is only a fragment of the input. The parsed version is available from `stream.accumulated_message`, in the `input` of its `:tool_use` content blocks.